**`validate_regex`**

`validate_regex(text)` is a Python helper for code-based grading that checks regular expressions produced by Claude in a prompt evaluation. It strips whitespace from both ends of the text and hands it to `re.compile()` within a `try` block. Successful compilation returns 10, while an `re.error` returns 0. Import the `re` module before defining it.

```python
import re

def validate_regex(text):
    try:
        re.compile(text.strip())
        return 10
    except re.error:
        return 0
```